Since dawn, an agent built on the Claude API has been reconciling a birdwatching club's sighting records. Hours in, its latest response reports about 4K `input_tokens`. The volunteer who maintains it concludes that the agent forgot its earlier work and starts writing code to paste old notes back into every request.

That workaround is unnecessary. The agent uses prompt caching, and `input_tokens` in the `usage` object counts only the uncached remainder processed at full price. The rest of the long prompt was served from the cache. To confirm it, the volunteer checks the sum rather than the single field:

`input_tokens + cache_creation_input_tokens + cache_read_input_tokens`

Here `cache_read_input_tokens` counts tokens served from cache and `cache_creation_input_tokens` counts tokens written to it on this request. Their total with the 4K is the full prompt size, which shows the context is intact.